# How to connect Motherboard to Claude, and how to disconnect it

Motherboard is a service knowledge platform for field service teams, and its connector lets Claude read a company's Motherboard workspace. These steps cover setting it up and removing it.

**Before you begin**

You need a Motherboard account, and it must be one your company has provided. The connector cannot be used without such an account.

**Connecting**

1. Find your workspace name. It is the first part of your company's Motherboard web address.
2. Add the Motherboard connector to Claude and enter that workspace name.
3. Sign in with your Motherboard account.

**What changes after you sign in**

Each request Claude makes to Motherboard runs under your account and your role. The result is that Claude's view of the workspace matches yours: anything you are not permitted to see in Motherboard stays out of Claude's reach as well.

Connecting does not give Claude the ability to alter anything. The connector is strictly read-only, which rules out creating, changing or deleting records, taking actions, and posting messages.

**Disconnecting**

You can end the connection whenever you like. Open Motherboard, go to Settings > Connected agents, and disconnect from there.